**Q: If I add `"format": "email"` to a string field, will the Claude Agent SDK guarantee that my agent returns a valid email address?**

It won't. In a structured output schema, which you pass through `outputFormat` in TypeScript or `output_format` in Python, the SDK accepts the `format` keyword as an annotation, but its validator doesn't enforce it. A schema like this one is accepted:

```python
schema = {
    "type": "object",
    "properties": {
        "contact": {"type": "string", "format": "email"},
    },
}
```

Passing the SDK's validation therefore doesn't tell you that `contact` holds a well-formed address, so check the value in your own code if that matters. The version is relevant too: before v2.1.205, any schema that contained `format` was treated as invalid.